A Python program that calls Claude Managed Agents on Amazon Bedrock, a beta offering, needs a client that picks up credentials from the default AWS credential chain and sends its agent requests to `https://bedrock.{region}.amazonaws.com/anthropic`. The class in the `anthropic` package that does both is `AnthropicBedrock`:

```python
from anthropic import AnthropicBedrock

client = AnthropicBedrock()
```